**PDF preparation checklist for the Claude API**

PDF preparation for the Claude API covers four properties of the file:

- Fonts should be standard ones.
- Text should be clear and legible.
- Pages should be rotated to their proper upright orientation.
- Large PDFs should be split into chunks when needed.

Splitting matters because dense documents can fill the context window before they reach the page limit of 600 per request (100 when the request's context window is under 1M tokens).